Authors of MCP event servers should expect the setup hook `on_subscribe` to run more than once for the same poll subscription, and SHOULD make it idempotent. The repeat comes after a restart, when the first poll to arrive calls the hook anew so that the upstream listener is rebuilt. SEP-3415, the MCP Events Extension created 2026-10-05, explains the cause in its non-normative SDK guidance: poll subscriptions are tracked in a lease table, soft state that the SDK never saves and that is no part of the protocol.